The errors "Insufficient scope: Activity Feed" and "Key not restricted to the organization" can appear when an older key calls the Compliance API for a Claude Console organization that is linked under a Claude Enterprise parent and has Enterprise Frontier Safeguards (EFS). What matters is the key's creation time relative to accepting the EFS and Enterprise Data Controls terms. The fix is a fresh Console Admin API key made after acceptance. That key reaches this one organization's activity, and sibling organizations under the parent stay out of its reach.